**Q: Before I set aside time for Anthropic's Claude Code webinar for government teams, what's on the agenda? Is there a demo?**

There is, and it comes in two parts. Anthropic's on-demand webinar "Claude Code for State and Local Governments" has three segments. It opens with a brief overview of Claude Code, Anthropic's agentic coding tool, and of how state and local governments are deploying it against real use cases. The middle segment is the two-part demo, which shows a policy change and a modernization assessment carried out on a real benefits app. The session's final segment opens the floor to audience questions.